A developer at a furniture retailer has built a help bot that answers questions from product manuals. Each Friday she reads a hundred answers by hand and marks them right or wrong in a spreadsheet, and she wants a machine-readable verdict instead.

The Claude Cookbook guide "Retrieval augmented generation" (published July 2, 2024) shows an end-to-end evaluation in which a second model acts as judge. In the recorded run, Claude 3 Haiku generated the answers and Claude 3.5 Sonnet graded them. The judge compared each Generated Answer with a reference Correct Answer and replied in this shape:

```
<content>
<explanation>The Generated Answer is correct. ...</explanation>
<is_correct>true</is_correct>
</content>
```

A failing answer gets `<is_correct>false</is_correct>`. The explanation comes first and the verdict second, both inside `<content>` tags. The full evaluation takes a while and may hit rate limits, depending on usage tier.